Setting up an automated build, a DevOps engineer needs to know whether the test job for the shopping assistant's loop requires an API key, and what the running service will need later.

For `shopping_agent_runtime` in Anthropic's commerce-agents repository, the two answers differ. The default client reads `ANTHROPIC_API_KEY` from the environment, or a token and base URL, so a service that uses the default client needs one of those set.

The tests run without any credentials, because they script the model with `commerce_common.testing.FakeClient`:

```bash
pytest shopping-agent/runtime-messages-api/tests
```

The engineer can leave the key out of this test job and set `ANTHROPIC_API_KEY`, or the token and base URL, in the environment where the agent serves real conversations.